Anyone who has written a cache breakpoint for the Claude API already knows the shape used to cache an advisor model's prompt: an object with `type` set to `"ephemeral"` and a `ttl`. In the beta advisor tool, that object is the value of `caching`. The lifetime defaults to `"5m"`; a one-hour lifetime needs `"1h"`, the only other accepted value.

```json
{
  "type": "advisor_20260301",
  "name": "advisor",
  "model": "claude-opus-4-8",
  "caching": {"type": "ephemeral", "ttl": "1h"}
}
```